The CodeRabbit plugin for Claude Code can be invoked in two ways. The first is its slash command, which reviews the user's code changes:

```
/coderabbit:review
```

The second is a natural-language request typed in Claude Code. The plugin's marketplace listing gives three examples: "Review my code", "Check for security issues" and "What's wrong with my changes?" Before either method is used, the CodeRabbit CLI (command-line interface) must be installed and authenticated.